Developer API keys are credentials for code that calls Claude, and each one is a secret. Anthropic's SDK and CLI pick the key up automatically once it is in the `ANTHROPIC_API_KEY` environment variable, which this bash command sets for the current shell session:

```bash
export ANTHROPIC_API_KEY="sk-ant-..."
```

Claude Platform has a second kind of API key with a different job: the Admin API key, whose purpose is managing an organization.